Four reads and one write cover what an HTTP client does with threads (per-agent event streams within a session) in Claude Managed Agents (beta). All paths begin at `/v1/sessions/{sid}/threads`. A `GET` on that path lists the threads, and adding `/{tid}` retrieves a single one. A thread's events come as a list from `GET /{tid}/events` or as a stream from `GET /{tid}/stream`. The write is archiving, sent as `POST /{tid}/archive`. These five calls make up the Managed Agents threads API.